**I run Claude Code on Bedrock and my credentials keep expiring. Can it call my own script to fix that?**

Yes. Claude Code has two settings keys for Bedrock credentials, and each one runs a command that you supply. The choice depends on where the credentials should end up.

Use `awsAuthRefresh` when your command refreshes the expired Bedrock credentials stored in `.aws`. Use `awsCredentialExport` when your command supplies the Bedrock credentials as JSON.

Either key can go in any settings file: user (`~/.claude/settings.json`), project (`.claude/settings.json`), local (`.claude/settings.local.json`), or the managed settings that your organization deploys. For credentials that keep expiring in `.aws`, `awsAuthRefresh` is the one that matches your situation.